# How to install a skill from Claude's directory, and how to change it

A skill is an add-on that Claude can use on its own when it is relevant to the task. These steps work in Claude and Claude Desktop.

**Open the directory**

1. Click "Customize" or "Plugins" in the left sidebar. On the web, visiting claude.ai/customize gets you to the Customize page as well.
2. Choose the tab you want: Skills, Connectors or Plugins. Each one can be browsed by opening the Discover tab.

**Add the skill**

1. Go to Customize > Skills.
2. Click the "+" button and choose "Browse skills."
3. Find the skill you want and click its "Add" button. It joins your skills list.

**After installation**

The new skill shows up in Customize > Skills already switched on, because directory skills are enabled by default. You don't need to activate it before Claude can draw on it. If you'd rather Claude stop using it, toggle it off whenever you like. The skill remains in the directory, so turning it back on later is possible.

**If you want it to work differently**

A skill installed from the directory is view-only. You can use it, but its contents can't be edited. To get a customized version:

1. Download a copy of the skill.
2. Modify the copy.
3. Upload the modified copy as your own skill.